`HIPAA` on the `Organization configuration` line of Claude Code's `/status` output indicates that a local session runs under the Claude Enterprise HIPAA configuration. When it is missing, check three causes in order:

1. **Wrong account or connection**: `/status` should show your organization on the `Organization` line and have no `API provider` or `Anthropic base URL` line.
2. **Blocked policy fetch**: look for an `Organization policy` line in `/status`, which gives the cause.
3. **Not applied yet**: ask the Primary Owner whether they have applied the configuration.